**`Authentication required · Sign in again to continue`**

`Authentication required · Sign in again to continue` is the wording of Claude Code's not-logged-in error in a session that the Claude Desktop app runs, such as the Code tab or Cowork. It means the session has no valid credential. To resolve it, sign in again from the Desktop app.